**Q: I'm new to Zoom OAuth. The Zoom plugin in Anthropic's knowledge-work-plugins repo lists strings like `zoom_rooms:read:room:admin`. How do I read them?**

Those strings are granular OAuth scopes. The partner-built Zoom plugin's OAuth skill includes a reference file, `granular-scopes.md`, that maps Zoom API endpoints to the scopes listed for them. For the Zoom Rooms, Zoom Rooms Account and Zoom Rooms Calendar endpoints, every scope has four parts:

```
zoom_rooms:<action>:<resource>:<level>
```

The action is `read`, `write`, `update` or `delete`, and the level is `admin` or `master`. Your example breaks down as action `read`, resource `room` and level `admin`, and it is one of the scopes listed for the Get Zoom Room profile endpoint.